**Returning only the summary text, with no wrapper**

To hand downstream code the summary alone, both wrapper tags and any lead-in text have to go. Start with a prompt that ends its instructions with "Do not preamble. Wrap your entire summary in <summary></summary> tags." The opening tag, plus whatever precedes it, is removed in Python after the call (`get_text` being a notebook helper that gives the reply's text):

```python
get_text(response).split("<summary>", 1)[-1].strip()
```

The closing tag is trimmed by the call itself:

```python
client.messages.create(model=model, max_tokens=max_tokens, system=..., messages=[{"role": "user", "content": prompt}], stop_sequences=["</summary>"])
```

This pairing of a split with a stop sequence comes from the Claude Cookbook summarization guide, whose sublease function defaults to `claude-sonnet-5-5`.